An audiobook publisher uses Claude to summarize each chapter for its listening app. When a summary mixes up two characters, the developer has been writing prompts and replies to a side file, because his traces show that a request happened but not what it said.

Two OpenTelemetry options in the Anthropic SDK govern the content of a span, the trace record for a request. The first, `traces.content_mode`, defaults to `metadata_only`. Setting it to `content` puts prompts and responses into the spans, which replaces his side file:

```bash
ANTHROPIC_OPEN_TELEMETRY_TRACES_CONTENT_MODE=content
```

Since chapters are long, the second option matters too. `traces.max_content_bytes` sets the content limit of each span and defaults to 0.75 MB. Its variable is `ANTHROPIC_OPEN_TELEMETRY_TRACES_MAX_CONTENT_BYTES`.

Those are the Python option names, and TypeScript, Java and PHP use `traces.contentMode` and `traces.maxContentBytes`. If his code passes `open_telemetry` to the client, it overrides both variables.